Porting a home-repair advice bot from one programming language to another, a contractor copies the configuration that made the old version try again after Claude declined a request. He isn't sure that the same names apply in the new codebase.

That configuration belongs to client-side fallback, which Claude Platform implements as middleware in the SDKs. The middleware has names and options in each SDK, and it differs by programming language, so a line-by-line translation is a risky way to port it. The Client-side fallback reference lists the middleware's names and options per SDK and describes how it differs by language. The contractor looks up the SDK for the target language, uses the names and options given for it, and reviews the language differences before treating the port as equivalent.